**Two teammates, two ways of sorting Claude API failures**

*One colleague checks `429` everywhere, and another compares against `"overloaded_error"`. Both use the Claude API SDKs. Is one of them doing it wrong?*

Neither is. A Claude API SDK error can be classified along two lines. The first is the HTTP status code of the response. The second is the API error type string, which every `APIStatusError` subclass exposes through `.type` or the language's equivalent (`.errorType()` in Java, `.Type()` in Go). They describe the same failure from different sides: `rate_limit_error` goes with 429, and `overloaded_error` goes with 529. What both colleagues should avoid is matching on the text of the error message.